**Browsing OneNote and opening a single item**

With `Notes.Read` or `Notes.Read.All` granted to the local Microsoft 365 connector, Claude in Claude Desktop can see OneNote notebooks with their sections through `onenote_list_notebooks` and a section's pages through `onenote_list_pages`. Those OneNote scopes require Claude Desktop 19.9903.0 or later. Opening one particular item, whether it is a OneNote page, a file, a calendar event, or a message, is the job of a different tool, `read_resource`.